**Q: I'm writing error handling for batch creation. Is the HTTP status all I have to go on, or are there more specific codes?**

There are specific codes. In addition to the general HTTP errors that any method can return, the Create a Message Batch endpoint of the Message Batches API (`POST /v1/messages/batches`) can report these values in `error.details.error_code` of the response body:

| `error_code` | HTTP status |
|---|---|
| `claude_code_key_creator_not_member` | 400 |
| `cmek_key_disabled` | 400 |
| `organization_on_hold` | 400 |
| `workspace_human_review_disabled` | 400 |
| `linked_billing_required` | 403 |
| `enforced_spend_limit_reached` | 429 |

Four different codes share status 400, so the status alone can't distinguish them. Read `error.details.error_code` to tell those cases apart, and keep a fallback path for the general HTTP errors.